Working defaults for enforcement posture, approval thresholds and brand watch let an IP practitioner begin using the ip-legal plugin after about two minutes of setup. In that time Claude learns the person's role, practice setting, jurisdiction and which of trademark, patent, copyright, trade secret and open source (OSS) work they do. This is the quick option, offered alongside a 15-minute full option, in the `cold-start-interview` skill of ip-legal in the anthropics/claude-for-legal repository.